A marketing coordinator has a product announcement spread across a slide deck, a written report and an HTML landing page, and each piece looks as if a different person designed it. She wants them to share one look without choosing every color and font by hand.

The theme-factory skill, kept in Anthropic's GitHub repository anthropics/skills at `skills/theme-factory/SKILL.md`, is built for this. A skill is a folder of instructions and resources that Claude loads to handle a specialized task. This one is a toolkit for styling artifacts with a theme, and the artifacts can be slides, docs, reports, HTML landing pages and similar outputs. It comes with 10 pre-set themes of colors and fonts that can be applied to any artifact. If none of them suits her announcement, the skill can also generate a new theme on the fly.